**Q: As a reviewer, I want the limitations up front. How much data sits behind the Binder Gauntlet PD-L1 back-test?**

The numbers are small, and the back-tests page says so. It covers nine binders in four formats and thirteen negatives, which are presumed rather than assayed, and it has no error bars. Each antibody Fv (variable region) was built as a single chain in two orientations, but those two count as one observation. The single-chain Fv constructs are the guide's own and are not a marketed format. KN035 is the camelid-framework domain in PDB 5JDS, and the domain in marketed envafolimab may differ from it.